**Which Common Room tools does the watchlist skill call once I've approved its writes?**

The watchlist skill in the Common Room plugin (anthropics/knowledge-work-plugins) names three. It uses `commonroom_update_object` to update a moved champion's title and company, and also to add contacts or accounts to a segment. It uses `commonroom_create_object` to create the champion, and it saves the new company if that company isn't in Common Room. When a segment is needed, `commonroom_create_segment` creates it. For an account that lost a champion, the skill adds a note with `commonroom_create_object`, using objectType Note and the organizationId. That note must say only what the data shows, with dates.